In the discernment-nudge skill from Anthropic's anthropics/skills repository, brainstorming is treated as a boundary call. Pure brainstorming usually doesn't need the nudge, meaning the follow-up questions Claude appends to help a user scrutinize an answer, because the user is the judge of the ideas. The picture changes if the brainstorm shades into concrete recommendations such as "go with option B because…". The recommendation part can then merit a nudge even though the brainstorm itself did not.